A developer prototyping a museum audio-guide script writer has an identity token mounted as a file in her container. She wants the Claude API authentication settings spelled out in code while she experiments, with no API key involved.

The Anthropic Python SDK accepts Workload Identity Federation settings through the `credentials` argument. `IdentityTokenFile` points at the file holding her provider's JWT, and `WorkloadIdentityCredentials` combines it with the rule, organization, service account and workspace IDs. The SDK exchanges the JWT for a short-lived token and refreshes it, so the call to `claude-opus-5-6` looks like any other.

```python
from anthropic import Anthropic, WorkloadIdentityCredentials, IdentityTokenFile

client = Anthropic(
    credentials=WorkloadIdentityCredentials(
        identity_token_provider=IdentityTokenFile(
            "/var/run/secrets/anthropic.com/token"
        ),
        federation_rule_id="fdrl_...",
        organization_id="00000000-0000-0000-0000-000000000000",
        service_account_id="svac_...",
        workspace_id="wrkspc_...",
    ),
)

message = client.messages.create(
    model="claude-opus-5-6",
    max_tokens=1024,
    messages=[{"role": "user", "content": "Draft a welcome for the sculpture hall."}],
)
print(next(block.text for block in message.content if block.type == "text"))
```

She replaces the placeholder IDs with her own values.